After an afternoon of drafting a campaign in Claude Cowork, Gareth, an agency account director, has corrected the same things several times: shorter openings, the client's preferred sign-off, a fixed list of assets. He has started keeping these notes in a text file to paste in next time.

He can drop the text file. A plugin skill such as /draft-content, from the Marketing plugin, is a starting point. It can be customized with his own practices and expertise, or the work he has just done can be saved as a skill of his own. In the same task he tells Claude:

```
Make what we've done in this task so far into a skill, or edit the /draft-content skill with my feedback.
```

It takes a few minutes of conversation, and the skill runs with his standards from then on.